The /tags command and the + > Tags menu item are the two ways to add a tag to a Claude chat, Claude Code session, or Cowork task. A user either chooses + > Tags in the message box or types /tags, and then picks a value, for example a cost code like CC-1042. Both belong to the beta of tags on chats and sessions, announced December 11, 2026 for Claude Enterprise.